**`text` survives the handover; thinking blocks may not**

`text` blocks are kept at any position when a server-side fallback (Claude API, beta) assistant turn is sent back. `thinking`, `redacted_thinking` and `connector_text` blocks depend on position: those placed before the last `fallback` block, which marks the final change of model, are left out, while those after it are kept. A `connector_text` block holds the text that some responses have between tool calls. The distinction comes up only after a refusal partway through a stream.